**How to turn a shared Claude for Government Web project into a skill**

Shared projects do not exist in Claude Desktop connected to Claude for Government. The replacement has two parts: the project's instructions become a skill (a reusable way of teaching Claude one task), and its reference files move to a shared folder. Follow your agency's policies for sharing data throughout. These steps build the skill, and they are for the person who created the project.

1. Import the project into Claude Desktop, accept its instructions, and make its files readable. The docs page *Replace shared projects* covers those steps and supplies the prompt for step 2.
2. Open the project and paste that prompt into the message box. Attach any files your teammates added to the project, then send.
3. Answer Claude's questions. It lists the project's steps, rules, and files, and you say what to keep. Do not type passwords or private details.
4. Claude writes the skill as a file and suggests test requests. Select **Save** on the file.
5. Open **Plugins**, then **Skills**, and open the new skill. Read its description and every instruction. Confirm that the steps match how your team works, that it contains no passwords or private details, and that your agency's policies allow sharing it.
6. Start a new conversation outside the project and send one of the suggested test requests. Look for the skill's name in the steps of the reply, expanding them if they are collapsed. If the name does not appear, make the description more specific and try again.